**Concise, stepwise guidance in an Agent Skill**

Concise, stepwise guidance means short instructions arranged as steps and paired with a working example. In Agent Skills, where a skill's instructions live in its `SKILL.md` file, this style tends to outperform exhaustive documentation. It comes with a check for skill authors: anyone who notices that they are covering every edge case should stop and consider whether most of those cases are better handled by the agent's own judgment.